Swapping pilot participants for a bike-shop repair-ticket assistant went half right: the departing mechanic vanished from the roster at once, but the new shop owner still couldn't connect his account the next day.

The assistant is a Linked billing app (beta), and in the Claude Console its test users, the only people who can link before launch, are managed in the **Test users** list under **Who can link** on the **Settings** tab. Additions and removals save differently. After typing an address and clicking **Add**, you must click **Save changes**. A removal takes effect when you confirm with **Remove**, with no **Save changes** needed, and it ends every connection that person approved. The Console also won't remove a saved test user while the tab holds unsaved edits, so click **Save changes** or **Discard** first. Here, the new owner's address was never saved.